**I've built agents before and I'm skimming the Code with Claude lineup. Someone told me the "Ship your first Managed Agent" session gets the whole thing done in about six functions. Is that right, and what do they cover?**

That's right. The session builds its incident-investigator agent on Anthropic's Managed Agents platform in six functions. Across those six, participants define three things, an Agent, an Environment and a Session, then stream events and wire up custom tools. The session's description lists the work as "define an Agent, Environment, and Session, stream events, and wire up custom tools, all in six functions."